Mike Krieger's Python-to-TypeScript port was prompted by the compile step, according to Anthropic's July 16, 2026 code migration article. His team's internal tool ships to users as a single binary. Producing it with the Python toolchain took roughly eight minutes per platform, for a 30-minute wait across the build matrix on every release. After the port, the same compile took about two seconds, the binary started 6x faster, and the team retired a separate deployment pipeline.